After a Bash command finishes in a Git repository, Claude Code can display a diff of the files that changed during the run and hand the changed-file list to PostToolUse Bash hooks. Read that list with care, because it covers changes made while the command was running, and some may come from a different program or a separate Bash call. Whether this recording happens is controlled by the Boolean key `bashEditDiffEnabled`, which needs Claude Code v2.1.269 or later.